# Annotated TypeScript: routing the label answer in a file frame

With beta file checks on, Inference hooks sends a Claude Enterprise organization's AI security server a file frame for each covered upload. The function below is server-side policy code. Its arguments are the value of `file.sensitivity_labels.type` and the `label_id` values collected from `labels`. The returned strings name the organization's own policies.

```typescript
function routeFile(type: string, labelIds: string[], blocked: Set<string>): string {
  switch (type) {
    case "found":
      if (labelIds.length === 0) return "unlabeled-policy";
      if (labelIds.some((id) => blocked.has(id))) return "deny";
      return "other-rules";
    case "unreadable":
      return "unreadable-policy";
    case "not_applicable":
      return "other-rules";
    case "not_checked":
    default:
      return "not-checked-policy";
  }
}
```

**No file bytes are used.** Anthropic reads Microsoft Purview Information Protection labels directly from the file whether or not **Send file content** is on. With it off, the default, the frame carries neither bytes nor text. Extracted text from an allowed file can still arrive in a prompt frame while **Check prompts and tool calls** is on.

**`found` has three exits.** A match with a blocked GUID is denied, and an empty list goes to the unlabeled-file policy. A non-match continues to further rules, because the list stops at 16 entries and may be incomplete.

**`not_applicable` falls to other rules.** It marks a kind of file from which Anthropic reads no labels.

**`default` shares a branch with `not_checked`.** An unknown value gets the same handling as a skipped or unfinished read.

**Two policies must be written.** The rule has to state an outcome for `unreadable` (a label is possible, but none could be read) and for `not_checked`. Mapping either to allow creates a bypass: encryption can produce the first, and a file crafted to break the read can produce the second.